**A teammate changed our workspace so it no longer allows the inference geography that one of my sessions uses. Will my next message just queue up until that's fixed?**

No, it gets rejected. In a Claude Managed Agents session with async tools (beta, header `managed-agents-2026-04-01`), the API rejects a message that you send while the workspace doesn't allow the session's inference geography. Compare that with a message the API accepted just before the session's budget cap, which does wait, at least until you raise or remove the budget. Have your code handle the rejection, and don't treat the message as delivered to the agent.